A developer looking for PKCE implementation details in the oauth skill of the Zoom plugin for Claude will find them in two places: the skill's `concepts/oauth-flows.md` file and Zoom's official sample repositories. Those are the destinations named by the skill's PKCE example, which supplies no code itself. That example is `skills/oauth/examples/pkce-implementation.md`, inside `partner-built/zoom-plugin` in the GitHub repository anthropics/knowledge-work-plugins.